**A shorter tool list for a commit helper**

Kwame, a DevOps engineer, is setting up a Claude Agent SDK helper that writes commit messages for staged work. He listed the commit command in the options, then wondered whether Claude would be blocked from looking at the staged changes first, and started adding another entry for that.

The extra entry isn't needed. Claude can run `git diff --staged` in an Agent SDK session without an entry in `allowedTools` (TypeScript) or `allowed_tools` (Python), because it is a read-only command. His list can hold the commit pattern alone. In TypeScript:

```typescript
allowedTools: ["Bash(git commit *)"]
```

The Python equivalent inside `ClaudeAgentOptions` is:

```python
allowed_tools=["Bash(git commit *)"]
```

With either form, Claude can view the staged diff and then make the commit.